**Questions and answers: reading a cookbook-audit report**

The cookbook-audit skill in the anthropics/claude-cookbooks repository reviews Cookbook notebooks and presents its findings in a fixed format.

*What does the headline number mean?*
It is an overall score out of 20. Narrative Quality, Code Quality, Technical Accuracy, and Actionability & Understanding are each scored out of 5.

*What appears at the top of the report?*
The Executive Summary comes first, with the overall score, 2-3 bullet points of key strengths and 2-3 bullet points of critical issues.

*Where are the scores explained?*
Detailed Scoring gives every dimension a brief justification with specific examples.

*Where does an author find what to change?*
Specific Recommendations offers a prioritized, actionable list. Examples & Suggestions then quotes excerpts from the notebook with concrete improvements.

*What standard is an introduction held to?*
The skill's checklist wants a hook stating the problem (1-2 sentences), an explanation of why it matters (1-2 sentences), and 2-4 bulleted learning objectives, known as Terminal Learning Objectives (TLOs) and Enabling Learning Objectives (ELOs). The focus should be the value delivered and not the machinery built. One sentence on broader applications is optional.

*What about the body and the ending?*
Sections should progress logically under headers and teach by demonstration, with explanation ahead of each code block and what was learned after it. The conclusion should tie back to the objectives, summarize what was accomplished, suggest applications to the user's context, and point to next steps or related resources.